**Q: The Claude Security sample for Bedrock uses `us-west-2`, but we work in a different AWS region. What do I have to edit?**

Start with `aws-region` on the `aws-actions/configure-aws-credentials@v4` step. That change is enough for the Claude Security plugin's GitHub Action if your region's model prefix is still `us.`. When the region uses another prefix, replace `us.` in both model lines shown here:

```yaml
          default_sonnet_model: us.anthropic.claude-sonnet-5
          default_opus_model: us.anthropic.claude-opus-4-8
```

The prefix also appears in the IAM policy on the job's role, in the resource `arn:aws:bedrock:*:*:inference-profile/us.anthropic.claude-*`, and has to be changed there as well.